**Q: I'm new to this and a bit nervous. If I ask for stock ideas through the idea-generation skill in Anthropic's financial-services repo, what should I have ready?**

The first step of the idea-generation skill in anthropics/financial-services tells Claude to ask you for six parameters. Direction means long ideas, short ideas or both. Market cap, the size of the company by market value, can be large, mid, small or micro. Sector is either one specific sector or cross-sector. Style is value, growth, quality, special situation or event-driven. Geography is US, international or global. The last parameter is theme, meaning any specific thematic angle you have in mind; the skill's examples are AI, reshoring and aging demographics. The style you pick determines which quantitative screens are run in the next step.